**Q: Which keys can I index without checking in the `get_context_usage()` result? Python SDK.**

Eleven keys are required in `ContextUsageResponse`, the `TypedDict` that `ClaudeSDKClient.get_context_usage()` returns in the Claude Agent SDK for Python: `categories`, `totalTokens`, `maxTokens`, `rawMaxTokens`, `percentage`, `model`, `isAutoCompactEnabled`, `memoryFiles`, `mcpTools`, `agents` and `gridRows`. The `categories` key holds a list of `ContextUsageCategory` entries. Each entry carries `name`, `tokens` and `color`, plus an optional `isDeferred` flag, so use `.get()` for that one.

```python
def summarize(usage):  # a ContextUsageResponse
    print(usage["model"], usage["totalTokens"], usage["percentage"])
    for category in usage["categories"]:
        print(category["name"], category["tokens"], category.get("isDeferred"))
```

Keys outside that list, such as `autoCompactThreshold` and `apiUsage`, are optional.